**Is it worth the trouble to keep tool-call traces when all I report is the final eval number?**

For hill-climbing a Claude app, where you edit and re-run a fixed eval over many rounds, yes. A bare score difference is a black-box delta: you can't attribute it to a cause, and it may not generalize beyond the cases you ran. An eval with an inspectable mechanism lets you see why a variant won. A tool-call trace is one kind of evidence, and an artifact that the variant wrote and later reused is another. When you have a choice between evals or slices, prefer the one that exposes this kind of evidence over one that returns only a number.